**Investigating a host that a Claude Tag allow entry can't unblock**

Suppose that a team wants to allow a host and submits a domain entry for its Bundle through the Claude Tag API. (The API is in beta, serves only Claude Enterprise organizations, and expects `anthropic-beta: experimental-claude-tag-2026-10-21`.) The response is a `400` with the code `credential_host_restricted`, although the request involved no credential.

The code also applies to domain entry requests, where the message opens with `match.hosts` and speaks of "a network rule of the organization that this API cannot change". In this situation the organization already blocks the host, and the entry that does the blocking is one that the API has no means of changing. A read-only entry is one example. An entry inside a Bundle that the API can't change is another.

The team has to choose between two fixes. When the host isn't essential, it leaves the host out of `match.hosts` and sends the request without it. When the host is needed, someone changes the block entry in claude.ai. A block entry that claude.ai doesn't list is a matter for the organization's Anthropic account team.

Two general debugging tools help with the surrounding questions. To understand a channel's present configuration, read what applies in that channel: the result presents each setting and tells where the setting comes from. To understand what was altered, look at the Claude Tag Activity Feed events, which record the settings that a given change touched. A team can use the first to check the settings of the channel it cares about, and the second to review a colleague's edit.